**Q: `debug-model` with no file path. What happens?**

Claude is instructed to ask you which model to review. The `debug-model` slash command, part of the financial-analysis plugin in Anthropic's anthropics/financial-services repository, covers both cases in its closing instruction:

```markdown
If a file path is provided, use it. Otherwise ask the user for the model to review.
```

When you supply a path, the command tells Claude to use it as the financial model to audit. The argument hint, `[path to .xlsx model file]`, shows that the expected input is the path to an Excel .xlsx file. When you leave the path out, the instruction is to request the model from you.